Three minutes after a circuit breaker trip, a Claude Enterprise organization's AI security server may start seeing prompts that no user sent. Anthropic issues them in the background, no more often than about once a minute, to learn whether the server works again. Replying with any valid verdict is enough, and deny counts as well as allow; even a files-only server must respond. Success brings enforcement back, and failure keeps the breaker tripped with further tests to follow. This is automatic recovery in Inference hooks, and it continues only if no Inference hooks setting has changed since the trip.